**Parsing the HIPAA feature refusal**

```json
{
  "type": "error",
  "error": {
    "type": "invalid_request_error",
    "message": "The requested features are not available for HIPAA-configured organizations: code_execution."
  }
}
```

The Claude API returns a `400` like this to HIPAA-enabled organizations when a request includes features that aren't eligible under HIPAA readiness. The text after the colon, `code_execution` here, names what was refused. Take those features out and retry. The absence of this error doesn't show that a request's features are covered by the Business Associate Agreement (BAA), so coverage has to be checked against the BAA itself.